**Q: Can someone show a complete Python worker that serves my own tool in a Claude Managed Agents self-hosted sandbox, imports included?**

Write the tool as an async function decorated with `@beta_async_tool`, then return it from the `tools` factory of `EnvironmentWorker`, the SDK worker, after the built-in toolset:

```python
import asyncio
import os
from anthropic import AsyncAnthropic, beta_async_tool
from anthropic.lib.environments import EnvironmentWorker
from anthropic.lib.tools.agent_toolset import beta_agent_toolset_20260401


@beta_async_tool
async def get_order_status(order_id: str) -> str:
    """Look up an order in the internal fulfillment system by order ID."""
    return f"Order {order_id}: shipped"


async def main() -> None:
    environment_key = os.environ["ANTHROPIC_ENVIRONMENT_KEY"]
    environment_id = os.environ["ANTHROPIC_ENVIRONMENT_ID"]
    async with AsyncAnthropic(auth_token=environment_key) as client:
        await EnvironmentWorker(
            client,
            environment_id=environment_id,
            environment_key=environment_key,
            workdir="/workspace",
            tools=lambda env: [*beta_agent_toolset_20260401(env), get_order_status],
        ).run()


asyncio.run(main())
```

Create `/workspace` before starting the worker. The agent also needs a `custom` entry in its `tools` named `get_order_status`. Claude Managed Agents is in beta.